Each sign-in connection on Claude Platform, meaning the record of a lasting link between an app and a user's Claude account, holds a set of tokens. In the beta for signing in with Claude, these are the tokens from the offline-access sign-in that made the connection, plus those from every refresh afterward. When the sign-in asks only for sign-in scopes, the connection belongs to the user, not to an organization, and a user has at most one with a given app.